# How to run Anthropic's road trip planner quickstart locally

The road trip planner is a Claude Managed Agents sample app in the `anthropics/claude-quickstarts` repository.

## What to have ready

- Node 20 or later.
- The `ant` CLI, version 2.0 or later, installed with `brew install anthropics/tap/ant`.
- `jq`.
- Anthropic auth for an organization that has Managed Agents access: run `ant auth login` once, or use an API key from platform.claude.com.
- Two free vendor keys: a National Park Service API key, which is emailed instantly, and a Windy Point Forecast API key on the free tier.

## The guided route

```bash
cd managed-agents/roadtrip-planner
npm install
claude "walk me through setting this up"
```

The last command reads `skill.md` and drives the remaining steps.

## The manual route

```bash
ant auth login            # or put ANTHROPIC_API_KEY in .env
cp .env.example .env      # fill in NATIONAL_PARK_SERVICE_API_KEY and WINDY_API_KEY
./agents/setup.sh
npm run dev               # http://localhost:3000
```

## What the setup script creates

`./agents/setup.sh` runs `ant apply` on four files. Two of them define agents: the planner in `agents/roadtrip-planner.md` and the reviewer in `agents/plan-reviewer.md`. In each of these Markdown files, the frontmatter holds the agent's configuration and the prose below it is the system prompt. The other two define the environment, in `environments/roadtrip-planner.yaml`, and the vault that will hold the vendor credentials, in `vaults/roadtrip-planner.yaml`.

Order matters for the two agents. The planner has a roster, its list of agents it coordinates, and that roster names the reviewer's file. For that reason `ant apply` creates the reviewer before the planner and pins the planner to the reviewer's version. When the script finishes and the dev server is running, the chat is served at http://localhost:3000.